Before starting a new AI practice, a team may want to know which parts its AI policy already covers, which are missing and which conflict. An answer of that shape, with suggested language per gap, a timing recommendation and a registry entry where needed, comes from checking the proposal on six points: oversight, vendor data use, disclosure, affected parties, automation level and use case coverage. Claude is instructed to run this check in the direct query mode of the policy-monitor skill in Anthropic's claude-for-legal repository.